**Getting a chronological cost report from the Claude API**

A report that runs from the oldest period to the newest needs three settings on Get Cost By Dimension: a `time_bucket_width`, `order=asc`, and `order_by=time`. Leaving `order` at its default puts the most recent bucket at the top instead. In both directions, the rows that share a bucket are listed with the largest `amount` first. Omitting `time_bucket_width` produces an ordinary ranking by `amount` even when `time` is requested. This beta endpoint returns a 400 error for organizations with HIPAA readiness enabled.

```http
GET /v1/organizations/analytics/cost?starting_at=2026-09-01T00:00:00Z&ending_at=2026-09-02T00:00:00Z&time_bucket_width=1h&order_by=time&order=asc
anthropic-beta: analytics-usage-cost-2026-08-24
```